**My `PostToolUse` hook in Claude Code rejects some results. I'd like Claude to see why and carry on with the turn. Is there a switch for that?**

There is: `continueOnBlock`. Claude Code 2.1.139 (May 11, 2026) added it as a config option for `PostToolUse` hooks. With `continueOnBlock` set to `true`, the reason your hook gives for rejecting is fed back to Claude and the turn continues. Since that text is what Claude receives, write the rejection reason so it says what was wrong. The option was introduced for the `PostToolUse` event specifically, and it needs version 2.1.139 or newer.